**Q: Is answering No to the PHI question a harmless way to unlock EFS on a linked organization?**

It can get that organization access, but it's hard to reverse. If a linked organization doesn't process protected health information (PHI) and lacks Enterprise Frontier Safeguards (EFS, in beta), click **Change** at the end of the Verification Portal's **Enterprise Frontier Safeguards** page and answer the question. Ask your account team if **Change** or the question is missing.

Anthropic keeps a record that the organization doesn't process PHI, and only Anthropic support can remove it. A company with a Business Associate Agreement (BAA) and Legacy Zero Data Retention (ZDR) must not answer **No** for its current organization, which might already hold PHI. It also shouldn't link that organization from another one or request the record.